**Per-user credentials, frequent changes or no MDM**

Profiles per device group become hard to manage when every user has their own credentials or when settings change often, and some organizations have no MDM at all. Each of these situations points to the same way of delivering configuration for Claude Desktop on third-party (3P), the managed setup that activates third-party inference: run an HTTPS endpoint that hands out each user's settings at sign-in. That delivery model is called a bootstrap server.